Last Tuesday a colleague of Ngozi's checked the team's zipped plugin collection and closed the terminal. Ngozi now wants to compare that result with today's, so she looks for a way to fetch it again and searches the organization's activity records.

She will find it in neither place. Validate Plugin Marketplace Archive (`POST /v1/organizations/plugin_marketplaces/validate_archive`), in the Plugins API for Claude Enterprise organizations, records nothing on the Compliance API activity feed. What it returns, a `BetaPluginMarketplaceValidationReport`, is a report and not a stored object, so none of its contents can be retrieved later. The uploaded marketplace is not stored either.

To compare runs in future, the team should save the response body at the moment it arrives. For the older version, Ngozi can upload that `.zip` again and get a fresh report.